**Q: My agent scores badly, and I suspect the wrapper around the model deserves some of the blame. Is that plausible, and how would I tell?**

Your suspicion is reasonable. The scaffold, meaning the setup the model is run in, can have limits that look like capability gaps from the outside, according to the audit checklist in Anthropic's eval-audit-and-sweep skill. Its examples are a missing tool, an overly tight step or turn budget, a retry policy that gives up early, and a prompt template that drops part of the context. To attribute results to the right layer, the checklist suggests, where practical, varying the scaffold while holding the model fixed, or varying the model while holding the scaffold fixed.